An engineering manager running an incident drill watches a responder work out the right memory value for a crashing service. The responder proposes changing the running system directly because it would be quicker, and the manager has to decide how the change should go out.

The sample out-of-memory runbook in Anthropic's claude-cookbooks repository rules that shortcut out. The file, `managed_agents/example_data/sre/runbooks/oom.md`, is example data for the Claude Managed Agents cookbooks, and its fix reads: "open a PR against the infra repo with the corrected limit. Do not hot-patch the live deployment."

Under this runbook, the responder edits the memory limit in the Kubernetes deployment manifest, `infra/k8s/<service>-deploy.yaml`, keeps `requests.memory` at or below the new limit, and submits the change as a pull request (PR) to the infrastructure repository. Hot-patching, meaning altering the live deployment in place, is explicitly excluded.